**Timing the switch to your own bucket in the Claude Console**

Because a storage change isn't immediate, a workspace needs its bucket selected ahead of any traffic that must be stored there. With Enterprise Frontier Safeguards (EFS, beta), the selection is made per workspace once the Amazon S3 bucket has passed **Test setup**. Check that you're in the right organization, since the resulting tie should be treated as permanent. Then open that workspace's **Data retention** page and pick the **Enterprise Frontier Safeguards** card. The final steps are choosing your bucket under **Sealed Safety Data storage** and saving.